Every time Claude proposes a change, a new comparison tab opens in Beatriz's editor. She writes small configuration scripts in VS Code on a laptop with a narrow screen, and the extra tab pulls her away from the file that she was reading. She would rather check the edit in the same place where she approves it.

Claude Code 2.1.361, released January 6, 2027, added an Open Diff Before Edit setting for the new look in VS Code. Turning it off lets her review Claude's edits in the permission request instead of in a diff tab, the tab that shows the changed lines.

Beatriz turns Open Diff Before Edit off. She still reviews each proposed edit; only the location of the review changes. The setting was added for the new look of Claude Code in VS Code.